**Q: I just took over admin duties for our Claude Desktop on third-party (3P) rollout. Where do I turn off the things users can add on their own?**

Four keys in your managed configuration control this, and each one defaults to `true`, so users can add these things until you change them. Set a key to `false` to restrict it:

- `isLocalDevMcpEnabled`: users can't add local MCP (Model Context Protocol) servers in Settings.
- `skillCreationEnabled`: users can't create or upload skills in the app.
- `userPluginUploadsEnabled`: users can't upload plugins or create them with Claude.
- `userPluginMarketplacesEnabled`: users can't add or use their own plugin marketplaces in the app.

You can set any of the four, so you can, for example, block local MCP servers and user marketplaces while still letting people create skills.